A freelance developer, Tomasz, is building a tool for a language school that turns recorded speaking exercises into text. He has a signed token ready but needs to know which address receives the audio and how to present his credentials.

The Fast Mode Node Example in the Zoom plugin's scribe skill, part of Anthropic's knowledge-work-plugins repository, shows both. Synchronous transcription requests go by POST to the Zoom Scribe endpoint `https://api.zoom.us/v2/aiservices/scribe/transcribe`. The credential is a JSON Web Token (JWT), placed in the header as `Authorization: Bearer <token>`. The example uses the same address and the same header whether it sends an uploaded file as multipart data or sends a JSON body. Here is the multipart call, where `token` is the JWT and `form` is the `FormData` holding the file and its settings:

```js
response = await fetch('https://api.zoom.us/v2/aiservices/scribe/transcribe', {
  method: 'POST',
  headers: { Authorization: `Bearer ${token}` },
  body: form,
});
```